`axt.anthropic.com/<organization UUID>` is the origin of an organization's Access Transparency transparency log (beta, read through the Claude Compliance API). The verifier builds this string from the organization UUID and never accepts it from an API response. For UUID `25f6429a-3293-49bf-afed-cb312911554b` the origin is `axt.anthropic.com/25f6429a-3293-49bf-afed-cb312911554b`. Every checkpoint, the signed statement that commits to the log's entries, must open with that exact line. The comparison is byte for byte, and a checkpoint whose first line differs is rejected before any further work on it, signature checks included.